**The wait tool error persists although `tools` has a `wait` entry**

A developer can see `a request with a running or late result needs an entry for the wait tool` from the Claude Messages API even though `tools` lists something called `wait`. That happens when the listed tool is the developer's own. The order of the fix matters: first rename that tool together with its past calls in `messages`, then declare the async wait tool. Sharing the name doesn't turn a custom `wait` tool into the wait tool.